Elena's repository stores some files that her team never reads in raw form. They configured git to convert those files to readable text when showing differences, and local diffs look clean. In a Claude Code cloud session's diff view, the same files show up without that conversion, and she suspects her git setup is broken.

Her setup isn't the cause. Claude Code computes the diffs in a cloud session's diff view from raw git blob content, meaning the file contents as git stores them. Diff drivers and `textconv` filters configured in the repository, the mechanisms her team uses to customize how differences are displayed, don't apply there. Editing that configuration won't change what the diff view shows, so Elena should read it as a comparison of the raw stored content.